None of the offered choices suits the developer of a theater box-office assistant built on the Claude API. During a `/claude-api hillclimb` session, which improves the app in rounds against a fixed eval of scored test cases, the agent asks which change to try next, and the developer has an idea of their own. They also plan to run later sessions headless.

The question arrives through the `AskUserQuestion` tool, which presents two to four concrete options per question and appends a free-text option automatically. The developer types the idea there. Because the tool supplies that option, the agent should not add an "Other" choice by hand. Headless runs differ: `AskUserQuestion` may not be available in them. In that case the workflow falls back to asking one short question at a time, rather than batching up to four related questions into a single call.